**The Code review switch on a repository's row**

The **Code review** switch turns Claude Code Review off for one repository while leaving that repository in the list. To use it, open **Organization settings > Claude Ship** on claude.ai, click **Edit** on the repository's row, and turn off **Code review**. The **Repositories** table then shows the repository as Off. A Claude Approvals policy can still start billed reviews there, unless the policy is changed or Approvals is turned off.